**Keeping an AWS key working on other hosts after adding an STS or IAM host**

By default, an AWS access key ID configured for Claude Code's Bash sandbox applies to every allowed host. That default disappears once a specific host list is set, so listing only an STS or IAM host leaves out the rest of the AWS hosts the key is used with. The remedy is to include those hosts too, for example `*.amazonaws.com`, in the `injectHosts` list on the key's `sandbox.credentials.envVars` entry.